# Questions and answers: where Claude Code reports managed settings problems

Managed settings are the values an organization deploys to every developer's machine for Claude Code to enforce.

**Which commands tell me whether a policy is in force?**
Two, both run on the machine in question. `/status` names the managed source that Claude Code selected, and `claude doctor` lists what it dropped. Use the pair to investigate a developer's report that a policy isn't applying, or to verify a rollout before it goes to the whole fleet.

**How does a developer learn that an entry was dropped?**
An interactive session opens with a dialog listing the invalid entries.

**What about scripts, where nobody sees a dialog?**
A non-interactive run with `-p` writes a summary to stderr.

**Which report helps most when fixing the policy?**
`claude doctor`, since it gives the source and the field of every invalid entry.

**Our deployment left `/etc/claude-code/managed-settings.json` readable only by root. What happens?**
If no admin source supplies a policy and the operating system denied the read, every session starts without that file's policies. The failure is recorded in `/status` and `claude doctor`, and a `-p` run prints it to stderr as well. The same rule covers a drop-in file, the `managed-settings.d/` directory and an MDM profile.

**Do all read failures let sessions start?**
No. Denied access is the only exception. When one of those sources exists, can't be read for another reason such as an I/O error, and no admin source supplies a policy, every session exits at startup and tells the user to contact an administrator.